A kayak outfitter's PHP booking site loads a Google credentials object in its bootstrap file. The developer adding trip-summary emails wants Claude calls to run as that identity, and is considering overwriting the server's environment at runtime to force it.

The SDK client for Claude Models on Google Cloud (Anthropic managed) can take the object directly when the client is created. In PHP the option is `googleCredentials`. The other languages name it as follows:

- Python: `credentials`
- TypeScript: `googleAuth`
- Ruby: `google_credentials`
- Java: `.googleCredentials()`
- C#: `GoogleCloudClientOptions.GoogleCredential`
- Rust: `.auth(credentials)`

The Go SDK lacks this option. An object passed this way ranks ahead of Application Default Credentials, the client's fallback, so the server's environment can stay untouched. It ranks behind a token provider, a function that returns access tokens, so the site must not also pass `tokenProvider` if the object is to be used.